Changing the advisor tool's `model` counts as an edit to `tools`. In an existing Claude Fable 5.2 or Claude Mythos 5.2 conversation, a request that then returns earlier thinking blocks fails the prefix check, which tests whether anything before a thinking block has changed, and gets a 400 error. The advisor tool is in beta. Make the change in new conversations, or send the `thinking-binding-controls-2026-08-01` beta header with this setting, a stopgap that can raise output tokens:

```json
{"thinking": {"type": "adaptive", "block_binding": {"prefix_mismatch_behavior": "drop_block"}}}
```